**Testing merchant-mcp-server**

merchant-mcp-server, the MCP server for the hosted merchant agent in Anthropic's anthropics/commerce-agents repository, has a test suite run with pytest:

```bash
pytest merchant-agent/managed-agents/merchant-mcp-server/tests
```

The tests connect to the server over an in-memory MCP session. They exercise the server's tool table, which lists its read, staged-write, write and live-write tools.